**Q:** Hi! I assumed anything that creates or deletes a resource shows up as a Management event in CloudTrail. Is that how Claude Managed Agents sessions work on Claude Platform on AWS? A list of the permissions would help too.

**A:** Session actions are Data events, CloudTrail's type for high-volume, data-plane operations, and that includes creating and deleting. The IAM actions in the `aws-external-anthropic` namespace are:

```text
POST   /v1/sessions               CreateSession
GET    /v1/sessions               ListSessions
GET    /v1/sessions/{id}          GetSession
POST   /v1/sessions/{id}          UpdateSession
POST   /v1/sessions/{id}/archive  ArchiveSession
DELETE /v1/sessions/{id}          DeleteSession
```

`ListSessions` and `GetSession` are the read actions. Updating, archiving and deleting a session each require a different action, so you can grant them independently.